**Reaching Claude Code managed settings through the Admin API in Go**

Go code that works with Claude Code managed settings through the Admin API depends on support that arrived on 2026-11-19. On that date the Admin API's plugin methods also gained the `sandbox_egress_restricted` error, which the API's write methods had received earlier, in 2.8.0 (2026-11-09). Both the settings and the plugin error came in Anthropic Go SDK 2.12.0.